**Sorting eval failures by input kind and field**

Failure sorting is the first diagnostic step in Claude Academy's Introduction to Evals course. Group the failed eval cases by the kind of input each one is and by the output field it got wrong. When failures cluster on one kind of input and one field, they usually share a cause, such as something the prompt left out. In the August 2026 Meridian demo, five of Claude Haiku 4.5's eight failures were reports with no risk section, all wrong on `top_risk`.